The `report-pack` skill in Anthropic's Small Business plugin says never to skip a scheduled delivery because data was incomplete. If a data source is down, `report-builder`, the skill that produces the report, marks the affected metric "n/a" and names the source, and the pack still ships. The skill's reason is that a pack with one gap and a note is useful, while a silent Monday reads as the plugin being broken and the owner stops expecting it.